A roster, the set of agents that a coordinator can delegate to in Claude Managed Agents (beta), may not include an agent that has its own `multiagent` field set. Adding one makes the create or update request fail validation. The restriction covers either `multiagent` type, and disabling workflows on the rostered agent does not lift it. It exists because only the session's coordinator delegates.